# Worked Example: A Roll-Forward That Does Not Foot

This example applies the roll-forward skill from the month-end-closer plugin in Anthropic's anthropics/financial-services repository. The amounts are made up for illustration.

Both endpoints are tied to records. The beginning balance, X, is tied either to the prior-period close package or to the general ledger (GL) balance at the prior-period end date. The ending balance, Y, is tied to the GL balance at the period-end date. Six movement lines sit between them.

| Line | Letter | Treatment | Amount |
|---|---|---|---|
| Beginning balance, per prior-period close | X | start | 120,000 |
| Additions or new activity | A | add | 30,000 |
| Accruals booked this period | B | add | 18,000 |
| Reversals of prior accruals | C | subtract | (15,000) |
| Payments or settlements | D | subtract | (40,000) |
| Reclasses or adjustments | E | add or subtract | −2,000 |
| FX (foreign exchange) translation | F | add or subtract | +500 |
| Ending balance, per GL at period end | Y | end | 112,700 |

A schedule "foots" when its lines sum to the ending balance. The skill requires this and expresses it as:

`X + A + B − C − D + E + F = Y`

The left side here is 120,000 + 30,000 + 18,000 − 15,000 − 40,000 − 2,000 + 500, which equals 111,500. The GL shows 112,700, so the schedule is short by 1,200.

That 1,200 is an unexplained item. A plug would be a balancing entry added only to make the totals agree, such as changing E from −2,000 to −800. The skill rules that out, and its instruction to Claude about the gap is "surface it, don't plug it."